**Q: What does the report from a crm-autopilot scheduled run look like? Is it a log of everything it did?**

It includes a tally of logged activity, but that isn't what comes first. The report from a standing run, the scheduled sweep of the crm-autopilot skill in Anthropic's small-business plugin, has four sections in this order:

```
### Needs you
### Logged automatically
### Proposed field updates
### No next step set
```

"Needs you" holds items such as drafted follow-ups to review or a passed close date to resolve. Claude is told never to open with a list of everything logged, because that reads as noise and trains the owner to skip the report. The owner acts on the first section and checks the rest when they want to.